**Q: Events in the MCP Inspector CLI: do I paginate the list by hand, and how do I poll one?**

No manual paging is needed for the list. `events/list` takes no companion flags and returns every event type the Model Context Protocol server has, across all pages.

To poll, use `events/poll`. It performs one poll of one event type, so it requires `--event-name`; `--event-arg` and `--cursor` are optional.

```bash
mcp-inspector --cli node build/index.js --method events/list

mcp-inspector --cli node build/index.js --method events/poll --event-name <name>
```

Each CLI run exits after its single request, which means another poll takes another run. The streaming method `events/stream` is rejected by the CLI.